# Code review: a `managedMcpServers` entry for the local Microsoft 365 connector

A pull request adds the built-in Microsoft 365 server to a Claude Desktop on 3P managed configuration. The author notes that the client ID comes from the desktop client app already registered for the remote Microsoft 365 connector.

```json
{
  "name": "Microsoft 365",
  "server": "microsoft365",
  "tenantId": "DIRECTORY_TENANT_ID",
  "clientId": "REMOTE_CONNECTOR_APP_CLIENT_ID"
}
```

**Shape: approved.** For configuration managed as JSON or a plist, the local connector is an entry in `managedMcpServers` whose `server` field is `microsoft365`. No installer belongs in this change, because the server is already part of the app. The entry is what activates it, since users cannot add the connector on their own.

**`clientId`: blocking.** The remote connector's app has consent only for that connector's own scope, which confines its tokens to the connector service. Local mode needs Microsoft Graph permissions directly. Adding them to this client ID would give any token issued for it direct, tenant-wide read access to Microsoft 365 data. Register a separate Microsoft Entra public client app for local mode and use its Application (client) ID:

```json
{
  "name": "Microsoft 365",
  "server": "microsoft365",
  "tenantId": "DIRECTORY_TENANT_ID",
  "clientId": "APPLICATION_CLIENT_ID_FROM_STEP_1"
}
```

The placeholder in `clientId` stands for the new local-mode app's ID.

**Defaults: please confirm.** The connector's form has five settings: Tenant ID, Client ID, Azure cloud, Access, and Sensitivity labels. This entry supplies the first two. It therefore matches a form with Azure cloud at its default of `global` (the alternatives are `us-gov-high` and `us-gov-dod`), Access empty for standard read access instead of an explicit scope list, and Sensitivity labels empty instead of naming labels to block.